**Briefing: how student evidence is used in math differentiation**

The `k12-lesson-differentiation` skill in anthropics/k12-teacher-skills turns one lesson into below, at and above versions. Its math reference treats formative-assessment (FA) data, meaning evidence of what students currently understand, as input at several points.

Claude is instructed to deliver the tiered plan first and only then ask for FA data. The request covers exit ticket results, diagnostic scores, or notes on where students got stuck. It offers a distinction to help the teacher answer: whether students understood the concept but lost the procedure, or seemed confused about what the concept means.

That distinction explains the weight the reference gives the question. It describes the math FA follow-up as "the highest-stakes follow-up of any subject", because the answer can switch the appropriate scaffold type between conceptual and procedural instead of merely refining an existing approach. Formal scores are not required, since the reference says an informal teacher observation also helps target the prerequisite warm-up.

The teacher plan records whatever evidence lay behind the groups. Its Flexible Grouping section states the evidence basis in one sentence, such as "Placed based on prior exit ticket on [standard]", and notes that groups can be revised after the formative check.

New evidence from the lesson feeds the final section, Next Steps. Students whose exit ticket passes (Got it) move toward the forward standard or an upcoming lesson. Those who are Almost there get a small-group or conferring move targeted at a specific gap. For Needs re-teaching, the plan names a particular reteach strategy, or raises a Tier 2/3 flag when the gap is persistent.